**The Claude plugin library**

Claude's plugin library is a growing set of plugins for common knowledge work. It covers sales, finance, legal, marketing, HR, engineering, design, operations, data analysis, and more, and each plugin comes pre-configured with the skills and connectors relevant to its function. The full collection of Anthropic-built plugins is on GitHub. Some plugins are built by partners and bundle the partner's own connectors and skills, such as Salesforce in Claude and Intuit QuickBooks in Claude.